An owner or staff member of a small company who wants more value from AI in daily work, whether that means handling the finances or producing marketing materials, has a dedicated place to learn on Claude Academy. Anthropic's learning site groups its resources for this audience into one collection, and the name of that collection is "Claude for small business".